**Turning effort up means raising the ceiling**

A Java team builds an architecture-review assistant on Claude Opus 5.6 and relies on compaction (in beta), which condenses long conversations into a summary. They are switching hard reviews from `medium` to `xhigh` effort, the control for how much the model thinks, and wonder whether their output limit of 16,000 still suffices.

It does not. For compaction summaries, 16,000 is the minimum in general, but at `xhigh` or `max` effort the limit should be at least 64,000 and the response should be streamed. The relevant request fields are:

```json
{
  "max_tokens": 64000,
  "output_config": {"effort": "xhigh"}
}
```

In the Java and PHP SDKs these appear as `maxTokens` and `outputConfig.effort`; C# and Go use `MaxTokens` and `OutputConfig.Effort`. Thinking counts toward the limit even when it isn't returned.